Claude Sonnet 5 and Claude Sonnet 5.5 are costed at identical input and output rates in Anthropic's Claude Platform guide "Optimizing for cost and intelligence." Input tokens are priced at $2 USD per million and output tokens at $10 USD per million. For Claude Sonnet 5.5, this applies to the figures from the runs of September 24, 2026. The match is stated for input and output prices; cache reads are priced separately and differ by model.